# What changed for Bedrock, Vertex and Foundry sessions in Claude Code 2.1.247 and 2.1.248

Claude Code sessions can run on Bedrock, Vertex or Foundry. Four changes in these releases name such sessions, and their conditions differ.

| Change | Version | Sessions or conditions named |
|---|---|---|
| Cross-session messaging with `SendMessage` and `ListAgents` | 2.1.248 | Sessions on the same machine on Bedrock, Vertex and Foundry, and when telemetry is disabled |
| `/loop` self-paced dynamic mode and no-prompt autonomous default | 2.1.248 | Always available, including on Bedrock, Vertex and Foundry |
| `/doctor` and `/status` line on why server-managed settings weren't fetched | 2.1.248 | Bedrock, Vertex, a third-party provider, or a custom `ANTHROPIC_BASE_URL` |
| Claude is told when a configured MCP server failed to connect | 2.1.247 | Bedrock, Vertex, Foundry, and any session with telemetry disabled |

The messaging addition covers sessions on the same machine. It came with a change to what a subagent sees: when a subagent uses `SendMessage` to reach another session, the result notes that any reply is delivered to the parent session's conversation and not to the subagent.

The diagnostics row differs from the first two because it reports on a state and does not extend a feature. The same `/doctor` and `/status` line also explains a failure to load the server-managed settings, and 2.1.248 added a startup warning for that failure.

The MCP change addressed a wrong inference. With the failure reported, Claude no longer concludes that the server's tools don't exist.